The Conviso MCP Server is a plugin listed in the Claude marketplace. It exposes the Conviso Platform to MCP clients, meaning applications that connect to servers over the Model Context Protocol (MCP). Access runs in both directions: a connected client can read Conviso Platform data and can also write it. The marketplace listing names the data areas it covers as companies, projects, issues, assets, tickets, requirements, applications, scans, supply chain, AI-pentest and threat modeling.